Lars administers Linux machines. On his workstation he has a full graphical session, but most of his day is spent logged in to servers over SSH with no screen attached. His company routes Claude Code through its own gateway, and sign-in goes through the company's identity provider.

Claude Code 2.1.335 added something for each setting. For the servers, there is now a way to finish signing in to an organization's gateway through its identity provider from `/login`, over SSH or on Linux with no display.

For the workstation, the release brought the desktop commands to Linux desktops. Inside a session Lars can type `/desktop`, and from the shell he can run:

```bash
claude --desktop
```